**Claude Tag and pull request approvals**

Claude Tag, which opens draft pull requests on GitHub in response to Slack requests, can't approve a pull request it opened itself. The person who asked for the pull request, however, is able to approve it. A team that wants someone besides the requester to sign off can require a second approval on Claude's pull requests, which is set up as a separate step.